**Q: We run Claude Sonnet 5.6 on a message thread with web search and a JSON schema. A turn just stopped with `schema_enforcement_failed`. How do we get going again?**

Throw the entire response away first. That stop reason, which Claude Opus 5.6 and Claude Sonnet 5.6 return when the output never matched the schema, means `content` can be empty and the JSON can be cut short. Any tool calls in the response must not run.

Then send the request again, which can succeed. Because you are on a message thread, the resend goes out as a new thread. Plan for one side effect: server tools such as web search can run a second time on any resend.